`claude-fable-5-2` is the alias, the model ID to use, for Claude Fable 5.2 on the Claude API. The model is Active, with a 1M-token context window and a max output of 128K tokens. Its counterpart Claude Mythos 5.2, alias `claude-mythos-5-2`, has identical limits but is offered to verified organizations only. A raw HTTP request to the Models API retrieves the Fable model's details:

```bash
curl https://api.anthropic.com/v1/models/claude-fable-5-2 \
  -H "x-api-key: $ANTHROPIC_API_KEY" \
  -H "anthropic-version: 2026-10-21"
```